# How users sign in to the local Microsoft 365 connector

The local Microsoft 365 connector is a server that Claude Desktop on 3P runs on the user's device. Users cannot create it themselves, because it activates only from managed configuration. After an administrator deploys that configuration, the connector is listed under **From your organization** on the **Plugins** page, and selecting **Add** starts the Microsoft Entra sign-in.

What the user sees next depends on the device. A Windows or macOS machine that is set up for the OS identity broker presents a system account picker. Tokens obtained this way include the device identity claim, which is what a device-based Conditional Access policy such as *Require compliant device* inspects. Where the broker is unavailable, the system browser handles sign-in by default, and such a policy blocks it unless the browser can present the device identity.

Administrators of Windows devices can skip the picker by setting the `microsoftAuthDefaultAccount` configuration key to `enabled`, so that the work account already signed in to Windows is used. The key comes with requirements, and the picker still appears in certain cases.

The two operating systems react differently to an incomplete broker setup when `microsoftAuthBroker` is at its default, `auto`. A Mac falls back to the browser, including when the broker rejects the app's sign-in request; the usual reasons are an absent broker redirect URI or an absent Extensible SSO configuration profile. Windows does not fall back when the redirect URI is missing. Its broker shows `AADSTS50011`, closing the dialog counts as canceling, and the error repeats until the URI is registered. Setting `microsoftAuthBroker` to `disabled` moves Windows to the browser, subject to the same device-identity limit.